**scan-plugins: reviewing large plugins in parts**

The scan-plugins GitHub Action (anthropics/claude-plugins-community) splits a plugin with more than 1.5 MB of text into up to 40 parts of at most 1 MB each before sending it to Claude. Every file appears in at least one part. The list of files, along with the manifests, hooks and MCP configuration at their usual paths, appears in all of them. The plugin passes only if every part does. There is a stated limitation: each part is judged by itself, so a problem that shows only in two files of different parts can be missed.